Each `mcp.allowed_hostnames` line in self-hosted Claude Managed Agents permits one exact Model Context Protocol (MCP) hostname, optionally narrowed to a port. Writing `mcp.example.com` allows that name and none of the subdomains beneath it. With no port in the entry, whoever is able to save an agent can direct it at any port on the host. For a host that runs other services too, use the form below:

```yaml
mcp:
  allowed_hostnames:
    - mcp.example.com:443
```